A credit union's members type questions about mortgage refinancing into a support chat built on the Claude API. The answers run to several paragraphs, and for the whole time one is being written the member sees only a spinner. Some members assume the chat has frozen.

Streaming addresses this symptom. With streaming, the user receives the answer progressively and does not have to wait until the entire response has been generated. The member can start on the first sentence while the rest is still arriving, which reduces the perceived response time, meaning how long the wait feels. For a customer support chatbot whose responses may be lengthy, streaming can improve user engagement and satisfaction. The developer uses the Anthropic Streaming API to receive the response in chunks of text and has the chat window display each chunk as it comes in.